**Mapping a query to a saved reference in one call**

Given raw counts in an AnnData object and the path to a saved reference model, one function call yields both the mapped data and the query model:

```python
adata_mapped, model = map_query_to_reference(
    adata_query,
    "reference_scanvi_model/",
    model_type="scanvi"
)
```

The model type may be "scvi" or "scanvi", with "scanvi" as the default; the other defaults are `max_epochs=100` and `confidence_threshold=0.5`. The scvi-tools skill of Anthropic's bio-research plugin defines this helper as the complete pipeline of its guide to scArches (single-cell architecture surgery), under the name `map_query_to_reference`.